**I run a project channel in Slack and spend half my time writing updates and nagging people for approvals. What can Claude take over?**

Both chores match a Claude Tag use case called "Track projects and chase approvals". Claude Tag is Claude working in Slack, and this use case is aimed at PMs, leads and anyone else who runs a project channel. Claude posts standing status digests, and it follows up on sign-offs that have stalled. You don't need any connection, which is a tool an admin links to the channel; an issue tracker such as Linear, Jira or Asana is optional. To make the digest recurring, set up a routine, which turns the use case into a scheduled job.